**Q: I customized the Claude Small Business plugin weeks ago, but one skill's output still isn't laid out how I want. I assume I'm stuck with it now that setup is done?**

You can change it. Any skill in the Small Business plugin can be updated at any time, including after you've run it and seen what it produces. Tell Claude what you'd like different. Claude then shows an updated version of the plugin, and you need to save the plugin again at that point. Repeating this as you work through real tasks makes the skills fit your habits and your preferred output more closely over time.